The lead-lookup component of Zapier for Sales, a Claude marketplace plugin, searches a sales team's CRM (customer relationship management system) through Zapier. It finds contacts, leads and deals in Follow Up Boss, Salesforce, HubSpot, Pipedrive, Close or LeadConnector. Beyond finding records, it adds notes and tasks, and it answers questions about the sales pipeline.